Hana's shell script for launching Claude Code runners uses `set -u`, and it aborts on certain requests when it reads a variable that doesn't exist.

Her script is the `spawn-runner` hook in Claude Code self-hosted environments (public beta on Team and Enterprise plans), where three variables can be unset:

- `CLAUDE_RUNNER_META_<LABEL>` holds the session's value for a label named with `--hook-label`.
- `CLAUDE_RUNNER_CLIENT_PLATFORM` names the surface that created the session, such as `web_claude_ai`, `desktop_app`, `ios` or `scheduled_trigger`. It is unset for pre-warming requests and when no surface is recorded or recognized.
- `CLAUDE_RUNNER_SPAWN_REASON` says why Anthropic sent the request, such as `runner_lost` or `resumed`. It requires Claude Code v2.1.318 or later on the orchestrator and is unset when the request carries no well-formed reason.

Reading each with a default avoids the abort:

```bash
size="${CLAUDE_RUNNER_META_SIZE:-}"
platform="${CLAUDE_RUNNER_CLIENT_PLATFORM:-}"
reason="${CLAUDE_RUNNER_SPAWN_REASON:-}"
```